**Identifying a cloud sender of a flagged message**

Messages sent through Claude Platform on AWS or Claude Models on Google Cloud (Anthropic managed) can be attributed to a cloud identity in the Claude API's beta Get Review Item response (`GET /v1/compliance/review/items/{item_id}`). A Google Cloud caller shows a `gcp` provider with `project_number`. An AWS caller shows an `aws` provider with `account_id` and `signed_principal`, the IAM principal ARN that AWS signed. The AWS `subject` is the session ARN, or the principal's ARN without a session, and a role session's ARN ends in a name the caller may have picked. This actor type is `federated_actor`.